**Timeline: one session, one flaky MCP server**

This account follows a Claude Managed Agents (beta) session whose agent runs `claude-opus-5-6` and declares a Model Context Protocol (MCP) server named `github`. The server happens to be down when the session begins.

**Creation.** The session is created successfully. Neither MCP connectivity nor credentials are validated at this step, so a healthy creation response says nothing about the server. The user can interact with the session right away.

**The error.** Because the server cannot be reached, the session emits a `session.error` event. A refused credential would surface in the same kind of event.

**The application's choice.** The platform leaves the reaction to the developer. The application may block further interaction, trigger a credential rotation, or let the session proceed without the `github` tools. This application proceeds, since the user's first request needs only the built-in agent toolset.

**The retry.** The session reaches `session.status_idle`. When it next moves from `session.status_idle` to `session.status_running`, the connection is tried again. The server has recovered by then, and the attempt succeeds.

**A very large result.** After user approval, which the MCP toolset's default `always_ask` policy requires (the default differs on Amazon Bedrock), a tool call returns 180,000 characters. That exceeds the threshold of 100,000 characters, or about 25,000 tokens, so the platform saves the output to a file in the sandbox with no action from the application. `claude-opus-5-6` receives a truncated preview together with the file path and can read the whole result from that file.